# Decision Guide: Stopping Local Servers and Extensions in Claude Desktop

Enterprise plan owners have two related switches under Organization settings > Plugins > Connectors. Both are beta controls, work without an MDM tool, and need Claude Desktop 4.29.0 or later.

**Goal: local MCP servers that users add shouldn't run.** Turn off "Allow local MCP servers." Those servers no longer start.

**Goal: no desktop extensions.** Choose "Block all desktop extensions." Extensions that are already installed stop working, and nobody can install another.

**Goal: no local servers from either route.** Use both switches. A desktop extension can run a local server of its own, and turning off "Allow local MCP servers" leaves those running until extensions are blocked as well.

## Two questions to ask before relying on these switches

*Do your computers already carry a policy?* When a policy on a computer sets the key that matches one of these controls, the policy decides on that computer, even when it's the looser of the two. A machine whose policy enables local MCP servers through `isLocalDevMcpEnabled` follows that policy, not your Organization settings choice. The same rule covers the "Auto-updates" control, where `autoUpdaterEnforcementHours` also counts as a matching key.

*Will people sign in with personal accounts?* Controls in Organization settings follow the account. A personal account used in Claude Desktop isn't subject to them, even on a company computer. System policies, which administrators on Team or Enterprise plans deploy through MDM, Group Policy or Intune, are the other way to control the app.